Read timeouts on the model gateway and its proxies are the settings to adjust in self-hosted Claude Managed Agents when only long replies fail and replies don't stream. Raise them to match `limits.model_call_timeout`, which is 20 minutes by default. This fix applies to servers that use the `gateway` provider with its `streaming` setting off, since replies stream in all other configurations.